A systems administrator inherits a half-finished script that manages barrier rules on a Zoom account. It can list them, but she also has to add and remove some, and she cannot find the permissions under any account or group heading.

They sit under Meeting. The classic OAuth scopes reference in the Zoom plugin for Claude (anthropics/knowledge-work-plugins) places four information barrier scopes, or named permissions, in that category:

- `information_barriers:read:admin` and `information_barriers:read:master` cover listing Information Barrier policies and getting one by ID.
- `information_barriers:write:admin` and `information_barriers:write:master` cover creating, updating and removing policies.

The listing her script does today corresponds to a read scope. Adding and removing policies corresponds to a write scope. The write scopes are described as "View and manage information barriers", but the list and get APIs appear only under the read scopes.